**Writing, reading and removing organization spend limits in Python**

Writing an organization spend limit is a POST to /v1/organizations/spend_limits that yields a `BetaSpendLimit`, and the Anthropic Python SDK calls that method `set`, not `create` or `update`, neither of which exists here. A GET on the same path (`list`) yields `SyncPageCursor[BetaSpendLimit]`. One limit is addressed at /v1/organizations/spend_limits/{spend_limit_id}, where GET (`retrieve`) gives a `BetaSpendLimit` and DELETE (`delete`) gives a `SpendLimitDeleteResponse`. All four beta methods live on `client.beta.organization.spend_limits`.

```python
limit = client.beta.organization.spend_limits.set(**params)
removed = client.beta.organization.spend_limits.delete(spend_limit_id)
```